While reconciling costs for a home-brewing help bot on `claude-opus-5`, a developer sorts attempts into paid and unpaid. His rough rule is that an attempt with no output costs nothing. It holds most days and then misses by a little.

The bot uses server-side fallback, the Claude API beta feature (header `server-side-fallback-2026-07-01`) that retries a refused request on another model. Its rules for attempts without output have two parts. An attempt that declined before writing anything is billed only when the refusal belongs to one of the billed categories, so some of these cost money and others do not. He can read the category from `trigger.category` on the `fallback` block that follows the declined attempt. An attempt that couldn't start is not billed. Neither is one skipped by sticky routing, the behavior that skips the first model on later turns when `fallbacks` is kept.